The `.analytics` accessor under `client.beta.organization` in the Anthropic SDKs hosts two distinct APIs. One is the Claude Enterprise Analytics API, intended for Claude Enterprise organizations. The other is the Usage and Cost Analytics API, reached through `.analytics.usage` and `.analytics.cost`, which works for Claude Console organizations and Claude Enterprise organizations alike. Sharing an accessor does not make them one API.